**sec-default and tools that read as a delivered server's**

Without any `allowedMcpServers` allowlist, Claude Code's sec-default mod still refuses some `tool.register` calls from the `user` tier, where a person's installed plugins run. A plugin's tool is called:

```
mcp__<plugin>__<tool>
```

The registration is refused when that name would read as a tool of a server that the organization delivers. Such a server is either a `managedMcpServers` entry or a server of the enterprise `managed-mcp.json`, which the policy read names under that same key.